An engineer at a logistics firm has a Python client connected to a Model Context Protocol (MCP) server. The server exposes shipping notes, but his client has no way to pull them in, so he has been pasting them into prompts by hand.

What's missing is resource access. MCP resources are information that a server exposes for direct use in prompts, and a Python MCP client gets at them through a `read_resource` function that he implements. The function makes a request to the MCP server and processes the response based on its MIME type, the label that says how to parse the content. Before writing it, he adds two imports:

```python
import json
from pydantic import AnyUrl
```

`AnyUrl` wraps the resource's URI for the request, and `json` parses responses whose MIME type is `application/json`.